A translation platform found its new client, a publisher, on Anthropic's eligibility list. The developer expects to write two calls, one to register the publisher and one to record the match.

With Enterprise Frontier Safeguards (EFS), in beta on Claude Models on Google Cloud (Google managed), one call does both for a new end customer who uses the platform's product and bucket. It creates a user profile, the per-customer record whose ID accompanies that customer's requests, and marks it as eligible. Pass the eligibility list's ID and the default workspace's ID. In the Python SDK:

```python
client = anthropic.Anthropic()

profile = client.beta.user_profiles.create(
    name="Example Co",
    policy_attestations={
        "efs_edc_20261119": {
            "type": "list",
            "eligibility_list_id": "elst_011CZkZEw1jJdr7oATSiWoB2",
        },
    },
    workspace_id="wrkspc_01JwQvzr7rXLA5AGx3HKfFUJ",
    betas=["platform-efs-attestation-2026-11-05"],
)

print(profile.id)
```

The developer replaces the name and both IDs with the platform's real values, then stores the printed profile ID.